A finance lead at a small design studio keeps the company's trips and spending in Navan and wants to look at that data while working in Claude. She wonders whether the two can be connected at all.

They can, through the Navan plugin in the Claude marketplace, listed at claude.com/marketplace/plugins/navan. The listing sums up its purpose in one line: "Access and analyze your Navan financial and travel data." That covers the two kinds of information she cares about, the money side and the travel side.

To start, she opens the listing and selects the "Add to Claude" link, which opens in a new tab. The same page also names the plugin's tools, such as `expense___admin_searchTransactions` and `expense___admin_summarizeSpend`, so she can see what it offers before adding it.